`new_scope` on a `design_project_sharing_updated` activity in the Claude Compliance API (`GET /v1/compliance/activities`) says who a Claude Design project's link is set to work for after a change. "invited" means only the owner and individually invited members. "org" means anyone in the project's organization, where the organization's own sharing settings allow org-wide visibility. Projects created before link sharing was restricted may report a legacy "public". The field reflects only the project's stored setting: organization-level settings can further restrict who the link admits, and changes to those settings are not project events.